**The grant-rfp-writer pre-submission check**

The grant-rfp-writer skill in Anthropic's Small Business plugin sets a check to run before anything is sent. It has seven points:

1. Every compliance matrix row is complete. The matrix maps each solicitation requirement to the part of the response that answers it.
2. Every page and format limit is respected.
3. Every form is present and signed.
4. No placeholder or gap marker (a note flagging missing information) remains anywhere.
5. Portal registration is active and credentials are tested.
6. The deadline is confirmed.
7. File names and formats match what was specified.